EconomicAnalysis is one of the two tools in the Oxford Economics MCP connector, a plugin in the Claude marketplace. It provides narrative answers, and those answers are grounded in Oxford Economics reports and research. Numerical data and forecasts are the job of the connector's other tool, EconomicData.